The `sharepoint_*` file write tools in Claude's Microsoft 365 connector are `sharepoint_upload_file`, `sharepoint_update_file`, `sharepoint_create_folder`, `sharepoint_rename_item`, `sharepoint_move_item`, `sharepoint_copy_item`, and `sharepoint_delete_item`. Each of the seven requires `Files.ReadWrite.All` on a work or school account and is exposed when the organization enables write tools. Despite the prefix, they also work in OneDrive, wherever the user already has edit access. OneDrive for Business stores its files in a SharePoint library, so the same tools cover both services.